Readers of a poetry-study app often click the next poem before Claude has finished explaining the current one. The Rust developer has been hunting for an abort method to stop the stale explanation.

With the Anthropic Rust SDK (beta), cancelling is done by dropping. A stream that is dropped is cancelled, and so is any other request that hasn't finished, such as a pending `client.messages().create(params)` call. In this example, `reader_moved_on()` is the app's own check:

```rust
let mut stream = client.messages().create_stream(params).accumulate().await?;
while let Some(event) = stream.try_next().await? {
    if reader_moved_on() {
        break;
    }
    if let Some(text) = event.text_delta() {
        print!("{text}");
    }
}
drop(stream);
```

If the loop breaks early, `drop(stream)` cancels the unfinished stream, and the app can open a new one for the next poem.